**Drafting a 30-day pilot plan**

An admin who needs milestones, success metrics and a list of potential challenges for a nonprofit's pilot does not have to draft them alone. The planning task can go to Claude itself, as the Claude for nonprofits admin guide suggests for Phase 2, Activation. Its example prompt targets a fundraising team:

```
Help me design a 30-day pilot plan for introducing Claude to our fundraising team. Include milestones, success metrics, and potential challenges.
```